**Decision guide: where Claude starts with skill-creator**

The `skill-creator` skill, found in the skill-creator plugin of the anthropics/claude-plugins-official repository on GitHub, helps users build and improve skills for Claude through a loop of drafting, testing and rewriting. It does not assume that everyone begins at the start. Claude's job is to work out how far along the user is and join at that point.

**The user has only an idea, such as "I want to make a skill for X."** Claude can help narrow down the meaning, write a draft and test cases, settle how to evaluate, run the prompts and repeat.

**The conversation already holds the workflow.** When the user says something like "turn this into a skill," Claude mines the history before asking questions, noting the tools used, the step sequence, the corrections the user made and the input/output formats. The user may have to fill gaps and should confirm before the next step.

**A draft already exists.** Claude can go directly to the eval/iterate part of the loop.

**The user wants no evaluations.** A request like "I don't need to run a bunch of evaluations, just vibe with me" can be honored, and the work proceeds informally.

**It is unclear whether test cases are worthwhile.** The type of output sets the default. File transforms, data extraction, code generation and fixed workflow steps are objectively verifiable and benefit from test cases. Writing style and art are subjective and often do not need them. Claude suggests the fitting default, and the user makes the decision.

**The skill is finished.** A separate script, the skill description improver, can then optimize the skill's triggering. The order is flexible, so this timing is not mandatory.